**Q: Can Cowork just have my prep sheets ready every morning without me asking?**

Yes, with a scheduled task. In Claude Cowork, either ask Claude to set one up or open Scheduled in the sidebar. A prompt for this looks like:

```
Set up a scheduled task for every weekday at 7:30am: run /call-prep for each external meeting on today's calendar and write each sheet to the matching account's calls folder under Accounts.
```

Once the task is active, your customized `/call-prep` skill runs each weekday at 7:30 AM, builds a sheet for every external meeting on that day's calendar, and saves each one to that account's calls folder, so the prep is waiting before the meeting reminder fires.